With no arguments, `/claude-api latency-optimize` starts by profiling. It reads the code that calls the Claude API along with any timing logs, works out what users wait for and where the time goes, and reports two or three changes that fit, each with its risks and what measuring it would involve. Those changes are described, not applied. Since timing them spends real API money, the reply states the expected cost and asks for approval. If no code calls the Claude API, it says so and asks which code is meant.